**Can someone show me a terminal command for fetching a Workspace member?**

I'm new to all this and learn best by copying something that works. How would I ask the Claude API about one member of a Workspace from my command line?

**Answer:** A curl call to Get Workspace Member, a beta organization endpoint of the Claude API, looks like this:

```bash
curl https://api.anthropic.com/v1/organizations/workspaces/$WORKSPACE_ID/members/$USER_ID \
    -H 'anthropic-version: 2026-10-21' \
    -H "Authorization: Bearer $ANTHROPIC_API_KEY"
```

Three shell variables need values before you run it: `WORKSPACE_ID` holds the ID of the Workspace, `USER_ID` holds the ID of the User, and `ANTHROPIC_API_KEY` holds your API key. The first `-H` line sends the optional `anthropic-version` header, and the second sends the key as a bearer token. The request is a GET, and the reply is a `BetaWorkspaceMember` object in JSON.